"Is that job still going, and how much has it used?" is what an operations lead at a greenhouse supplier asks several times a day. The developer answers by scrolling through application logs that record each agent run's start.

Claude Managed Agents can be asked directly. The Python SDK has two read calls under `client.beta.sessions`. `list()` returns sessions, which suits an overview. `retrieve(session_id=...)` returns a single session object, and its `status` and `usage` fields are the ones that match the lead's two questions. The ID has the `sesn_...` form.

```python
import anthropic

client = anthropic.Anthropic()

sessions = client.beta.sessions.list()

session = client.beta.sessions.retrieve(session_id="sesn_011CZxAbc123Def456")
print(session.status, session.usage)
```

A small script around these two calls replaces the search through logs.